To get Claude working as a coding assistant in the command line, a developer has to install the software, then launch it and log in. The installation instructions are in Step 1 of the quickstart for the product. Launching and logging in both begin with one terminal command:

```
claude
```

Those two steps, installing and then running the command, are the setup process for Claude Code.